Hana, a game developer, has a Claude Code mod named `playtests`, a plugin that draws a pane counting test runs. She wants the number to last through module reloads and doesn't know which files to touch.

The feature is `$.state`, which keeps values for the length of a session. Setup takes three steps.

First, declare the values in a type declaration file, `playtests/types/index.d.ts`:

```typescript
declare module 'claude-code' {
  interface PluginState {
    'playtests': {
      runs: number
    }
  }
}
```

Second, point the manifest, `.claude-plugin/plugin.json`, at that file so that `claude plugin validate` can check the code against it:

```json
"types": "./types/index.d.ts"
```

Third, define, read and write each value in the JavaScript module:

```javascript
import { atom, read, update } from 'claude-code'

const runs = atom({ plugin: 'playtests', key: 'runs' }, 0)
// In the ui.render hook
const n = await read($, runs)
// In a Button
onPress: () => update($, runs, (value) => value + 1)
```